**Q: How much material is actually in plugin-dev?**

The README for plugin-dev, the Plugin Development Toolkit for Claude Code, gives totals in four categories. The core skills come to about 11,065 words across 7 SKILL.md files, the main file of each skill. The reference docs add about 10,000+ words of detailed guides. There are 12+ working examples, covering hook scripts, MCP (Model Context Protocol) configs, plugin layouts and settings files. Finally, the plugin has 6 utility scripts for validation, testing and parsing, which the README calls production-ready. The two word counts are marked as approximate in the README.